**My traces say things like "wrote plot.svg" and the grader gives a score. Why would a human need more than that?**

A filename tells the reviewer that something exists, not what it contains. In the `/claude-api hillclimb` workflow, a person reviewing a case should be able to see the actual artifacts the flow consumed or produced: input images or PDFs, computer-use screenshots, generated HTML, SVG or plots, and files the model wrote. With the full report viewer they are shown in the Transcripts tab; otherwise the reviewer opens them from the referenced path. For your plot, save it under the variant directory and list it in `attachments` on the trace turn that made it, with kind `svg` and a `ref` relative to the flow root.